A saving of 2,374 engineering hours went to a data services firm whose database migration ran 75.7% faster, Anthropic's Caylent case study reports. It gives a similar figure for a healthcare IT provider, where the migration went 73% faster. Both results came from Caylent Accelerate, the system in which Caylent runs Claude agents to carry out migration work for customers.